Marcus, a support team lead, has clicked through every lesson of a Claude Academy course over his lunch breaks. He checks his Your learning page for something to show his manager and finds nothing.

What he is looking for is a completion badge, and Claude Academy awards it for passing quizzes. Finishing lessons alone doesn't earn it. The requirement covers every lesson quiz in the course, and also the final assessment if the course includes one.

Marcus should open the course page and look for any quiz not yet passed. As soon as he passes the last required one, Claude Academy issues the badge immediately. He can retry a quiz as often as needed, with one exception: after reaching the daily limit on completion badges, the quiz reopens at midnight US Pacific time.